"Adaptive" and "Adaptive (always on)" are the two thinking labels in the comparison between Claude Opus 4.7 and the current lineup. Claude Opus 4.7 and Claude Haiku 5.5 carry "Adaptive". Claude Fable 5.2, Claude Opus 5.6, and Claude Sonnet 5.6 carry "Adaptive (always on)". Adaptive thinking lets the model decide how much to think, with the effort parameter steering it. It is distinct from extended thinking, which is the manual `budget_tokens` mode on earlier Claude models.